**Outcome evaluation and workflow runs**

Outcome evaluation in Claude Managed Agents (beta) applies to a session that has an outcome defined. No evaluation starts while a dynamic workflow run, a run the agent started for work with many pieces, is running. After the run emits `workflow_run.status_ended`, the server sends the agent an ending notice, and the agent's turn on that notice can start an evaluation.